# Code review: tool-call tracking modeled on the Multi-Agent Research System

**Change under review.** A developer is adapting the logging from the Multi-Agent Research System, the Python `research-agent` demo in `anthropics/claude-agent-sdk-demos`. The draft registers one hook, a function that intercepts tool calls:

```python
hooks = Hooks(
    pre_tool_use=[tracker.pre_tool_use_hook]
)
```

**Comment 1: the second hook is missing.** The demo intercepts every tool call twice, before and after execution. Its illustrated pattern lists both hooks:

```python
hooks = Hooks(
    pre_tool_use=[tracker.pre_tool_use_hook],
    post_tool_use=[tracker.post_tool_use_hook]
)
```

**Comment 2: check the record against what the demo tracks.** The demo captures the agent that made the call (RESEARCHER-1 and DATA-ANALYST-1 are sample labels), the name of the tool (WebSearch, Write, Bash and so on), the timestamp, and both the input parameters and the results. Results exist only once a tool has run, so the draft's before-execution hook cannot record them.

**Comment 3: compare the output with the demo's two log formats.** In `transcript.txt`, a person reads entries like this one:

```
[RESEARCHER-1] → WebSearch
    Input: query='quantum computing 2025'
```

In `tool_calls.jsonl`, each line is structured JSON. The start event, abbreviated here, names the agent and the tool, and the completion event reports `success` and `output_size`:

```json
{"event":"tool_call_start","agent_id":"RESEARCHER-1","tool_name":"WebSearch",...}
{"event":"tool_call_complete","success":true,"output_size":15234}
```

**Requested change.** Add `post_tool_use=[tracker.post_tool_use_hook]` so that the draft matches the demo's before-and-after tracking.